Rafael builds internal reports for an architecture firm. He wants a dropdown showing the kinds of labels available for his organization's projects, and he has been maintaining that list by hand in a config file.

Those label kinds are project tag keys, and the Anthropic TypeScript SDK reads them with two beta methods on `client.beta.organization.apps.projectTagKeys`. `list` fills the dropdown, and `retrieve` fetches a single key by its ID:

```ts
const keys = await client.beta.organization.apps.projectTagKeys.list({ ...params });
const key = await client.beta.organization.apps.projectTagKeys.retrieve(
  projectTagKeyID,
  { ...params },
);
```

`list` sends GET /v1/organizations/apps/project_tag_keys and returns a `BetaProjectTagKeysPageCursor`. `retrieve` sends GET /v1/organizations/apps/project_tag_keys/{project_tag_key_id} and returns a `BetaProjectTagKey`. In each call, `params` is the object of request parameters.